**Questions and answers about the MindMeister plugin for Claude**

*What is it?*
MindMeister is a plugin listed in the Claude marketplace. With it, users can build mind maps, search them and edit them in Claude.

*How does MindMeister describe itself?*
It calls itself "the refreshingly simple mind map tool to explore ideas and visualize information." By its account, users can map ideas, store them and share them, and the tool has been "trusted by millions since 2007." These are MindMeister's own claims.

*Is there a way to begin without designing a workflow?*
Yes. MindMeister provides what it calls template skills, meaning pre-built workflows. The uses it names are brainstorming, OKR planning, strategic frameworks, lesson plans and team meetings, and it says there are others.

*How does a finished map get to other people?*
The MindMeister MCP server, which connects a user's workspace to their AI assistant, lets an authorized assistant share a map as a view-only link. The assistant can also export the map as a file.

*Which export formats are offered?*
There are four: PDF, PNG, DOCX and TXT.

*Which tools relate to sharing?*
Share links are handled by two tools, `mm_share_links_create` and `mm_share_links_delete`. A third, `mm_collaborators_list`, lists collaborators.